**I'm new to pharma after years in general software. Why does everyone act like adopting AI here is so much harder than elsewhere?**

Anthropic's Life sciences AI adoption index page points to the cost of mistakes and to the state of the data. On mistakes, the page says that AI errors in life sciences have real consequences, and it gives three examples: a misplaced finding in a regulatory submission, a flawed protocol, and a citation that doesn't hold up under review. On data, it notes that life sciences data is fragmented across discovery, development and manufacturing.